**Hooks in Claude Code whose failure can't be made to block**

On some Claude Code events, blocking means telling Claude to continue its work: that is what exit code 2 does on `TeammateIdle`, `TaskCompleted`, `SubagentStop`, and `Stop`. Sending Claude back because a hook is broken would not help, since Claude has no way to fix a hook that won't run. Command hooks running in the background through `asyncRewake` or `async` form a second group whose failures can't be turned into blocks. For all of these, setting the `onFailure` field (v2.1.295 or later) changes nothing.